**Speaker notes: a five-minute meetup talk introducing Claude Sonnet 5.6**

**Slide 1: the release.** Open with the date: Claude Sonnet 5.6 was released on December 21, 2026. Show two links and explain how they differ. The announcement at https://www.anthropic.com/claude-opus-5-6-and-sonnet-5-6 is the launch post. Anyone asking about safety should go to the system card, https://www.anthropic.com/document/claude-opus-5-6-sonnet-5-6-system-card, which sets out the safety evaluations and deployment decisions for Claude Sonnet 5.6.

**Slide 2: "Should I use it?"** Resist giving one answer for the whole room. The decision rests on capabilities, speed and cost, and the platform's "Choosing the right model" guide at https://platform.claude.com/docs/en/about-claude/models/choosing-a-model teaches how to weigh the three. Mention that Claude Sonnet 5.6 is built for well-scoped coding, agent and enterprise workloads.

**Slide 3: what to type.** Put the Claude API model ID on screen:

```text
claude-sonnet-5-6
```

Someone usually asks about aliases or pinned snapshots at this point. Those two ideas and model IDs themselves are explained together in "Model IDs and versioning": https://platform.claude.com/docs/en/about-claude/models/model-ids-and-versions. Remind Amazon Bedrock (bedrock-runtime) users that their ID is `global.anthropic.claude-sonnet-5-6`.

**Slide 4: a public system prompt.** A system prompt is the set of standing instructions a model receives for a conversation. Many attendees will have met Claude Sonnet 5.6 in an app first, so tell them that the prompt it uses there is open to read. The release notes carry it at https://platform.claude.com/docs/en/release-notes/system-prompts/claude-sonnet-5-6. State the scope precisely: this is the prompt for claude.ai and the Claude apps.